Connecting Claude to a remote tool server was the next step for a podcast production tool written in C#. The developer also wants long editing chats trimmed as they grow. Searching the message types that the project already imports, in `Anthropic.Models.Messages`, turns up nothing for either job.

The official Anthropic C# SDK keeps its beta-endpoint types in `Anthropic.Models.Beta.Messages`. That namespace contains `BetaRequestMcpServerUrlDefinition` for the MCP server definition, plus the context-editing and compaction configs for the long chats. It also holds the beta equivalents of the everyday types: `MessageCreateParams`, `BetaMessage`, the `BetaTool*` classes and `Speed`. Shared beta constants sit one level up, in `Anthropic.Models.Beta`. Requests built from the beta message types go through `client.Beta.Messages.*`.

```csharp
using Anthropic.Models.Beta.Messages; // beta-endpoint types
using Anthropic.Models.Beta;          // shared beta constants
```